Partial or invalid JSON in a streamed tool input is a possibility that Claude API clients must plan for when the server's buffering and validation step is skipped. The safe handling is to collect the fragments as they arrive and protect the parse of the combined result against failure. That step is skipped under fine-grained tool streaming, the mode a tool enters when its `eager_input_streaming` field is `true`.